Step 5 of the early reachability audit, in the attack-surface-analysis skill of the Claude Security plugin for Claude Code, tells Claude to record each item's sensitivity properties and complexity numbers. Results are reported as numbers, not adjectives: a path is "complexity 41 across 212 lines with 9 allocation sites", not "very complex". Claude names how each measure was taken and records n/a where a measure does not fit the language or format, rather than inventing a number. Counting is done by reading, with the text tools that the skill's SKILL.md allows, and no complexity tool is run.